Leaving generous room for a long answer costs nothing against Claude API rate limits. Output is metered in real time, and only generated tokens count toward output tokens per minute (OTPM). Input works another way: an estimate made when the request starts is corrected to actual usage as the request runs, and that figure counts toward input tokens per minute (ITPM). The setting that can safely be made larger is `max_tokens`, which Java and PHP spell `maxTokens` and C# and Go spell `MaxTokens`.